**Q: A vendor sent me a Google Doc, and I've heard people can hide commands for AI tools in white text. Could that trick the Claude sidebar into doing something I didn't ask for?**

That attack is called prompt injection: someone else writes instructions into a file, sometimes hidden in white text or tiny fonts. Claude for Google Workspace, the beta extension for Google Docs, Sheets, and Slides, guards against it in three ways. It treats document content as data rather than commands, it labels hidden text that it finds, and it is designed not to follow a document's instruction to share the file, fetch a link, or contact anyone.

You should still review Claude's proposed actions before approving them. That review matters most in files received from outside your organization, such as your vendor's document.